**Q: What goes in each field of the Box entry under Managed MCP servers? I assumed the authorization server is the same address as the MCP server.**

They are different addresses. For Claude Desktop on third-party inference, fill in the Box entry in the Enterprise Admin Console like this:

| Field | Value |
| - | - |
| **Name** | `Box` |
| **Transport** | **Streamable HTTP** |
| **URL** | `https://mcp.box.com` |
| **OAuth** | **Bring your own client** |
| **Client ID** | The client ID generated in the Box Admin Console |
| **Client secret helper script** | The full path of the script that prints the secret, such as `/opt/corp/bin/box-mcp-secret` |
| **Authorization server** | `["https://api.box.com"]` |

Fleets with both macOS and Windows devices need two entries, named `Box-macOS` and `Box-Windows`, because an entry holds only one script path.